`dedup_key` is a top-level field in the body of a PagerDuty Events API v2 `POST /v2/enqueue` request, the call that triggers, acknowledges or resolves an alert. Its value is unique per incident, and events sent with the same key are grouped together. The `pagerduty-api` skill in Anthropic's claude-tag-plugins repository describes the field with this placeholder:

```json
"dedup_key": "<unique per incident — events with the same key group>"
```